`ALL_PROXY` on its own stopped applying to Claude Code's organization settings and policy requests in version 2.1.323 (November 12, 2026). From that release, a proxy set only through `ALL_PROXY` was no longer used for those requests. If your network needs a proxy for them, set `HTTPS_PROXY`, replacing the placeholder below with your proxy's address:

```bash
export HTTPS_PROXY="<your proxy address>"
```